**Q: If I strip out the company's name, the teaser is anonymous enough for the Investment Banking plugin's teaser skill, correct?**

Removing the name is only the start. The anonymization check in the teaser skill (anthropics/financial-services, Anthropic's GitHub repository) guards against identifying the company inadvertently. It bars brand names and product names along with the company name. Specific cities are replaced with regions such as "Southeast US" or "Midwest". Named customers or partners are out, as are logos, screenshots and identifiable imagery. Two rules are conditional: the employee count is left off if it is too distinctive, and revenue is shown as a range instead of an exact figure if the sector is small.